**Default task tools for a split-pane Claude Code teammate**

A split-pane teammate in a Claude Code agent team falls back to its own model's default task-tracking tools under three conditions: no `--tools` list, no deny rule, and no opt-in variable set for it. Claude Code provides those tools by default on Opus 4.7, Sonnet 4.6, Haiku 4.5, and earlier models. Opting in with a shell export doesn't reach the teammate. The route that does reach it is to place `CLAUDE_CODE_ENABLE_TODO_TOOLS` in the `env` block of `--settings` when launching:

```bash
claude --settings '{"env":{"CLAUDE_CODE_ENABLE_TODO_TOOLS":"1"}}'
```